Someone browsing the TypeScript MCP server quickstart for Claude Managed Agents in anthropics/claude-quickstarts will find no `agents/` directory, because this project does not create any agents. What it does require is a single environment, set up one time. The command to create it is written in `README.md` and in the file it is created from, `environment.yaml`.